**Does the OAuth app already point to the authorization server?**

If yes, this part of preparing for beta connector sign-up with Claude is finished, and nothing needs editing. If no, the developer opens the app in the Claude Console, enters the missing address on the **Settings** tab and clicks **Save changes**. For an app that is already live, that edit may trigger a review under which sign-in can be restricted to test users. The address in question is the app's redirect URI.